Free cash flow (FCF) appears in an equity research initiation report as bars, with FCF margin % drawn as a line on the same chart. Operating margin can be shown two ways: a waterfall running from gross margin to operating margin, or an EBITDA margin line. Plain line charts serve for gross margin, with notes on scale, pricing and mix, and for historical revenue, with growth % labels and key milestones marked. These choices are set by the report template of the initiating-coverage skill in Anthropic's anthropics/financial-services repository.